**Q: How do I point Claude Desktop on Linux at Claude for Government? I was going to copy the same three keys we use on Windows.**

Check the app version before copying all three. Place a JSON file at `/etc/claude-desktop/managed-settings.json` with these keys at the top level, substituting your Claude for Government host:

```json
{
  "bootstrapUrl": "https://<claude-for-government-host>/gateway-api/user/bootstrap",
  "disableDeploymentModeChooser": true
}
```

The file uses native JSON types, so `true` is unquoted, unlike the Windows string value. Add the third key, `"deploymentMode": "3p"`, only once the device runs Claude Desktop 4.16336.0 or later, where it is required. Earlier versions treat a key that they don't recognize in this file as an error. The file must also be a regular file, and both it and its directory must be root-owned and not group- or world-writable.